**I'm the entire enablement team for our Claude Enterprise deployment and can't write all the training myself. Does Anthropic have anything I can point people to?**

Yes, Anthropic provides four self-service learning resources, and each suits a different need:

- **Claude Academy** has interactive courses on Claude fundamentals, prompt engineering and advanced features.
- **The Use Case Library** collects curated examples of how Claude is applied across different business functions.
- **The Help Center** holds documentation and FAQs on Claude Enterprise.
- **The Docs Site** supports Claude Code and API use.

Send beginners who want lessons to Claude Academy, and people wondering what Claude could do in their role to the Use Case Library. Product questions about Claude Enterprise go to the Help Center, and developers will want the Docs Site.